The FHIR Developer agent skill covers three healthcare coding systems for Claude Code: LOINC, SNOMED CT and RxNorm. Knowledge of these coding systems is one part of what the skill gives Claude Code about HL7 FHIR R4, the standard for healthcare data exchange, alongside resource structures, cardinality rules, RESTful API patterns and validation implementation patterns.